A customer-managed encryption key (CMEK) is a key that an organization holds in its own cloud key service and that Anthropic uses to encrypt certain data that Claude stores at rest. Its protection runs forward in time only. The key covers data written after it takes effect, and data written before that point is not protected by it.